The review of a routine dashboard-tool contract comes back with nothing to push back on. A newly hired counsel worries that a very short note to the marketing lead will look as though she barely read the agreement.

A short note is what the stakeholder-summary skill asks for. The skill belongs to the commercial-legal plugin in Anthropic's claude-for-legal repository and compresses a completed review for a business reader. It tells Claude that if the honest summary is "this is fine, sign it," the summary should say that. It also warns: "Don't pad a clean review into three paragraphs to look thorough."

The business owner wants to know whether they can sign, what the catch is, and what they need to do. For a clean review, the skill's format offers this sample wording: "Clean agreement, no surprises, cleared to sign."